When choosing which API version to send to the Claude API, Anthropic advises picking the newest one wherever it can be used. Of the three versions released, that is `2026-10-21`. The two older ones are `2023-06-01` and the first release, `2023-01-01`. The choice is expressed in a request header:

```
anthropic-version: 2026-10-21
```